At https://claude.ai/admin-settings/claude-tag/channels/slack?scopeTab=advanced, the **Advanced** tab of Claude Tag's **Slack** page in claude.ai, an organization owner decides whether most manual Claude Tag edits are refused. That tab is also where the owner confirms the current state or lifts the restriction. Automation cannot do any of this, because no endpoint in the beta Claude Tag API (Claude Enterprise organizations only) reads or sets the value. The setting managed there is Claude Tag read-only mode.